To know that a signed checkpoint belongs to your organization's Access Transparency transparency log (beta), you need an identifier obtained independently of the Compliance API that you are checking. A checkpoint is the log's signed statement of its origin, size and root hash. Copy your organization UUID from the Claude Console Organization page (`platform.claude.com/settings/organization`), even though the Activity Feed's `organization_uuid` field holds the same value. Then prefix the UUID with `axt.anthropic.com/` on your own side. The result, `axt.anthropic.com/<organization UUID>`, is your log's origin.